Dmitri is the technical director of a web agency with experienced developers. He wants only a light set of limits on Claude Code: nobody should be able to launch it with the skip-permissions flag, and outside catalogs of plugins should be off limits. Everything else he is content to leave alone.

The closest match is `settings-lax.json`, an example settings file in the `examples/settings` folder of the anthropics/claude-code repository. According to the folder's comparison table, it does two things. It disables `--dangerously-skip-permissions`, and it blocks plugin marketplaces.

None of the table's other restrictions are marked for this file. It does not block user- and project-defined permission rules or hooks, deny the web fetch and search tools, or place approval or sandbox requirements on the Bash tool. Because the example is community-maintained and may be unsupported or incorrect, Dmitri remains responsible for checking his final configuration.